A team supervisor has to decide when a new agent may act without sign-off. ABC Legal's practice with Claude Managed Agents, described in Anthropic's August 17, 2026 customer story, ties that decision to evidence.

Most ABC Legal agents start with a human in the loop: the agent makes a recommendation that a person reviews before anything is acted on. The recommendation is either stored in the job and shown in a banner to accept or reject, or posted to a Slack channel for thread replies. Those responses build a labeled dataset of good and bad calls. It feeds the harvester and tuner loop, which turns feedback into proposed prompt changes, and lets the team write evals and benchmark agents across frontier models.

An agent shifts into automation mode once it proves as good as or better than humans on that specific task, and it stays under the same measurement framework afterward.